`BetaFederationIssuer` is the object returned by the Claude API's Create Federation Issuer endpoint, `POST /v1/organizations/federation_issuers`. It records an external identity provider that the organization trusts for the RFC 7523 jwt-bearer grant. The object has `type: "federation_issuer"` and a tagged `id`. Its `issuer_url` must match the `iss` claim of an incoming JWT exactly. This excerpt shows some of its fields.

```json
{
  "id": "fdis_01SDCCSbTxrXDpWc1phhtcfK",
  "type": "federation_issuer",
  "issuer_url": "https://token.actions.githubusercontent.com",
  "name": "github-actions"
}
```